Audience `api://AzureADTokenExchange` and issuer `https://token.actions.githubusercontent.com` are the values for the federated credentials that let a GitHub job sign in to Microsoft Foundry. One credential is added per full OIDC subject, such as `<subject>:pull_request`, where `<subject>` is the repository's subject prefix. They sit on a Microsoft Entra application dedicated to the job; CLI users also run `az ad sp create` for its service principal. The variables `AZURE_CLIENT_ID` and `AZURE_TENANT_ID` hold that application's IDs for the Claude Security GitHub Action workflow.